Two installs on one cluster, an install that was shut down, and an added host all raise the same question after a token leak on a Claude Enterprise MCP tunnel: whose certificate authority (CA) fingerprint must be printed? Both co-located installs need theirs printed, and so does the stopped one. The added host uses its first host's CA. The printed fingerprints form the first step of the certificate check, "List the CAs in use".